**Q: Our antivirus seems to be interfering with the Claude Science desktop app on Windows. How would I know which path to exclude?**

A: Read the error message in Claude Science. If security software holds the app's sandbox launcher, or quarantines files in an analysis environment, Claude Science names the affected folder in its error message so that you can add an exclusion for it. The sandbox launcher is the component that ships inside the app and starts sandboxed analysis processes in a Windows AppContainer, the operating system's built-in app isolation.

This behavior belongs to the old standalone desktop app. Access to it ended on December 16, 2026, or January 8, 2027 for Enterprise, and Claude Science is now in Claude.